**Q: A sample I found has `budget_tokens` and a teammate says "adaptive." Same mode? And can I disable thinking everywhere?**

They are different modes of Claude's thinking feature, in which Claude works through a problem in thinking blocks before it writes its answer.

`budget_tokens` belongs to extended thinking, the manual mode. You set a fixed thinking token budget on each request. With adaptive thinking, Claude makes the decision itself, choosing for each request whether to think and how much.

Disabling it everywhere is not a safe assumption. Turning off thinking, so that Claude answers with no up-front thinking, is available only on the models that allow it.